**`vault_ids` in a multiagent Managed Agents session**

`vault_ids` is passed at session creation and names the vaults whose credentials the session uses. In Claude Managed Agents (beta), vault credentials are session-scoped, so they apply to every thread, the context-isolated event stream in which each agent runs. Include a credential for every MCP server used across all agents. In the Python SDK:

```python
session = client.beta.sessions.create(
    agent=lead_agent.id,
    environment_id=environment.id,
    vault_ids=[vault.id],
)
```